**Two ways to keep a third-party token out of the sandbox**

Let sandbox code trade a hidden secret for an access token, and the token shows up in the response in full, readable inside the Claude Managed Agents (beta) sandbox. One remedy is to leave the call with your application, which keeps the API key and performs the request, so the agent holds no credential for that API. The other applies when the agent must call the service itself: obtain the token outside the sandbox, then save it as a credential in the vault.